**File pickers inside embedded MCP app UIs**

A native host picker is not the only place a user might choose a file in the Model Context Protocol (MCP), since an embedded app UI can present its own picker. The descriptor format that declares a file input should work there as well. To keep it reusable for those embedded surfaces, the File Uploads Working Group treats the matter as a cross-cutting concern and coordinates with the MCP Apps Working Group.